**Worked example: planning a grade 4 reading lesson**

Suppose a teacher requests a grade 4 English language arts lesson on a text she has chosen. The `k12-lesson-plan-creation` skill, from Anthropic's `anthropics/k12-teacher-skills` repository, places grade 4 in the 3–5 band, and its rules shape the plan as follows.

The "Learning goal" section opens with a one-sentence Big Idea, an enduring understanding tied to her text and unit. Below it are SWBAT (students will be able to) bullets naming specific sub-skills, drawn from Learning Commons Knowledge Graph learning components. A Prerequisite entry gives the prior standard by code and gist, plus one sentence on what students are assumed to know.

Next, "Vocabulary & anticipated challenges" defines 2–3 Tier 2 target words with their context in the text. It adds 3 misconceptions particular to this text and task, from the Knowledge Graph or training knowledge, each set out as *What students do* / *Why it happens* / *Teacher move*.

The lesson itself begins with a Launch in which one focused prompt activates prior knowledge and students meet the text fresh. During Close Reading the text stays at grade-level complexity without leveling. The first read is for gist, and the second has an assigned annotation purpose.

After the exit ticket comes the final section, "If you adapt this lesson". It identifies the 2–3 parts the lesson depends on, including the central representation or routine, and gives each a short research-based reason. Because this is grade 4, the reasons rest on text complexity, the basis for grades 3–12. A K–2 phonics plan would cite the Science of Reading instead.